**Clearing or restarting a Claude Code background session whose transcript was cleaned up**

A background session with nothing left to resume can be either removed or run again from the start. To repeat the task, Claude Code sends the original prompt as a new conversation when you run:

```bash
claude respawn <id>
```

To get rid of the leftover row, use:

```bash
claude rm <id>
```

Removal has exceptions. When one of the cases where Claude Code keeps a session applies, the row and its worktree stay, and the output of `claude rm` states why. The error `This session's saved conversation is no longer on disk` suggests both commands with the session's ID filled in.